Kwame, a QA engineer, is hand-writing a test message that asks a Model Context Protocol (MCP) server which resources it has. He wants the message to say which protocol version it speaks and which client is calling, and he isn't sure where those details go.

In the MCP 2026-07-28 example of a `resources/list` request, they sit inside `params._meta`, under keys prefixed with `io.modelcontextprotocol/`:

```json
{
  "jsonrpc": "2.0",
  "id": "list-resources-example",
  "method": "resources/list",
  "params": {
    "_meta": {
      "io.modelcontextprotocol/protocolVersion": "2026-07-28",
      "io.modelcontextprotocol/clientInfo": {
        "name": "ExampleClient",
        "version": "1.0.0"
      },
      "io.modelcontextprotocol/clientCapabilities": {}
    }
  }
}
```

Three things travel there: the protocol version string, a client info object with a `name` and a `version`, and the client capabilities, shown as an empty object. Kwame copies this shape and swaps in his test harness's own name and version.